If a visionOS app's window has ended up out of sight in the simulated room, bringing it back is the user's job. Look around or move until the window is visible, and only then request a check. The reason is a limit on what Claude does with an Apple Vision Pro simulator in Claude Code Desktop's iOS Simulator pane: tapping and typing in the app are supported, while looking and moving through the room are not. The pane is a macOS public beta and needs Claude Desktop v18.35363.0 or later for this device.